**When does a Claude Tag thread get a brand-new session? Can I force one?**

You can. Claude Tag, Claude in Slack, replaces a thread's working session in three cases, and the first is under your control:

```
@Claude !restart
```

Sending that archives the session right away and starts a fresh one that rereads the thread.

The second case is a session that gets stuck and fails. Its replacement starts when the next message arrives in the thread.

The third is a session that was deleted, for example by a retention policy or through the Compliance API. There, a new session starts when someone mentions Claude in the thread.